**Q: My Zoom Linux bot started raw recording without errors. How do I actually get at the audio?**

Subscribe to it. In the raw-recording flow given by the Zoom plugin's `meeting-sdk/linux` skill (anthropics/knowledge-work-plugins), the last step, taken once `StartRawRecording()` has succeeded, is a call to `subscribe` on the audio raw data helper. The argument is an audio delegate object, named `MyAudioDelegate` in the example:

```cpp
SDKError record_err = record_ctrl->StartRawRecording();
if (record_err != SDKERR_SUCCESS) {
    throw std::runtime_error("start_raw_recording_failed");
}

GetAudioRawdataHelper()->subscribe(new MyAudioDelegate());
```

Here `record_ctrl` is the controller returned by `meeting_service->GetMeetingRecordingController()`. In this flow the subscription line is reached only when the recording call returned `SDKERR_SUCCESS`, because any other result throws first. The Zoom Meeting SDK for Linux provides raw audio as PCM at 32kHz.